**What is `details.plugin_id` for in a name conflict?**

*Connection dropped on Create a plugin (Claude Platform Plugins API), so I resent it. Got `409 plugin_name_taken` with a `details.plugin_id`. Is that ID safe to hand to the rest of my job?*

Not yet. Get the plugin with that ID and test two conditions, both of which must hold:

1. The plugin is yours: its `created_by` is an `api_actor` with your key's `api_key_id`. If you don't know that ID or several runs share the key, also compare `release_notes` on the version named by `latest_version_id`.
2. Its `created_at` is not earlier than your first attempt, allowing for a difference between your clock and the server's.

If both pass, go on with that plugin. If either fails, follow the general guidance for the `plugin_name_taken` error.